**In my experience `sub` means the logged-in user. Whose identity is it in a workload authorization grant from Claude Managed Agents?**

It's the agent's. The grant is a short-lived JWT that lets an agent obtain an access token for your MCP server with its own identity, and Anthropic sets `sub` to an identifier for that agent. The value is assembled from two other claims, `tenant` and `agent_id`:

```json
{
  "sub": "wimse://identity.anthropic.com/issuers/iss_abcdefghijklmnopqrstuv/agent/agent_011CYm1BLqPXpQRk5khsSXrs",
  "tenant": "iss_abcdefghijklmnopqrstuv",
  "agent_id": "agent_011CYm1BLqPXpQRk5khsSXrs"
}
```

When your authorization server needs to recognize a particular agent, use `iss` and `sub` together, and don't authorize on `nickname`. Workload authorization grants are in beta and available by request.